**Can I put the judge's written rationale inside `grade`, next to the numbers?**

Keep it out of there. In the `results.jsonl` file used for hill-climbing a Claude-powered app, `grade` holds scores: a `{metric_id: number}` dict for a multi-metric eval, though a plain bool or number is accepted too. Reasoning goes in `explanation`, an optional sibling dict for judge-kind metrics that uses the same metric ids as keys:

```json
{ "grade": {"pass": 1, "quality": 7.2, "verbosity": 3.0},
  "explanation": {"quality": "Cites two sources; balanced."} }
```

Here `quality` is the judge-kind metric, so its score of 7.2 sits in `grade` and the judge's comment sits under the matching key in `explanation`.